The pause between a failed Claude API attempt and the retry that follows it has two possible sources in the Anthropic Ruby SDK. One is the SDK's own short exponential backoff, which applies when the response names no waiting time. The other takes effect when the response does specify how long to wait, which it does through the `retry-after` header.